`.outputConfig(...)` is the `MessageCreateParams.Builder` method through which effort reaches a Claude API request in the Java SDK. It takes a built `OutputConfig`, imported from `com.anthropic.models.messages.OutputConfig`, and effort is a field of that object. The request builder itself has no `.effort()` method, so the value always sits one level down.

```java
import com.anthropic.models.messages.OutputConfig;

OutputConfig output = OutputConfig.builder()
    .effort(OutputConfig.Effort.MEDIUM)
    .build();

// on MessageCreateParams.builder():
.outputConfig(output)
```